**To follow what child threads are doing in a multiagent session, do I need to open a stream for each one? I only want their status changes.**

The primary stream is enough for that. In multiagent Claude Managed Agents (beta) sessions, child-thread transitions are cross-posted to the primary stream. The primary thread reports status too: every session, multiagent or not, emits `session.thread_status_running` for its primary thread, so that event alone doesn't imply a child thread.

- `session.thread_status_running`: a thread began executing.
- `session.thread_status_idle`: a thread finished its turn and is awaiting input. It includes `stop_reason` (`stopReason` in Java and PHP, `StopReason` in C# and Go).
- `session.thread_status_rescheduled`: a thread hit a transient error and is retrying automatically.